The relay at a wildlife-tour company accepts the `rawPredict` requests of Claude Models on Google Cloud (Google managed). A developer moving an itinerary agent onto it plans to tack `:rawPredict` onto each model name and to ask for Google credentials. Neither step is right.

A self-hosted Claude Managed Agents server handles this relay with `inference.provider: gateway` and the `vertex-raw-predict` format. The suffix belongs in `url`, which must end in `/{model}:rawPredict`, and a `model_map` value can't contain a colon:

```yaml
inference:
  provider: gateway
  gateway:
    url: "https://llm-gateway.example.com/v1/projects/my-project/locations/global/publishers/anthropic/models/{model}:rawPredict"
    format: vertex-raw-predict
    model_map:
      claude-opus-5-6: "claude-opus-5-6"
      claude-sonnet-5: "claude-sonnet-5"
```

The server gets no Google credential under this format. It sends the gateway's own credential, so the `credentials` block that names the gateway's key stays exactly as it would for the other gateway formats.